Detaching an Amazon S3 bucket from its last workspace doesn't finish Anthropic's use of it under Enterprise Frontier Safeguards (EFS), which is in beta. The bucket moves to **Draining**, the status for customer-owned storage that a workspace once used, and it doesn't leave that status by itself. To end Anthropic's use of the bucket, an organization takes one irreversible step: it deletes the bucket's storage destination.